**My wallet holds ETH on both Ethereum and Arbitrum. Will the TRES-vs-DeBank check give me a separate row for each chain?**

Yes, by default it will. The tres-asset-balance-validation skill in the TRES Finance plugin for Claude Code matches native tokens per chain first. For each TRES native token balance, it uses the balance's platform context to find the DeBank entry with the same symbol and chain. In the skill's own example, a wallet with 0.00956 ETH on Ethereum and 0.001168 ETH on Arbitrum produces two comparison rows, one matched to DeBank's `chain: "eth"` entry and the other to its `chain: "arb"` entry. Aggregating across chains is kept as a last resort.